**Q: The onboarding guide events don't show the guide's name. How do I know which guide an event is about?**

Use `guide_short_code`. In the `claude_code_team_onboarding_guide_updated` activity of the Claude Compliance API feed (`GET /v1/compliance/activities`), this required field identifies the Claude Code team onboarding guide. It is the public URL handle shown in the guide's share link, so you can match an event to a guide by comparing the code with the link.

The activity may also include `guide_id`, the guide's tagged ID, but that field is optional and can be null. The name is missing because `guide_name` is withdrawn and never populated. Key your lookups on `guide_short_code`, since it is the identifier that the activity requires.